A developer pays for their own content on the Claude API and for nothing that Anthropic inserts on its own initiative for system optimizations. The distinction matters when reading a pre-send token total, because such automatically inserted tokens might be part of it although they are never billed. They are called system-added tokens, and the total in question comes from the token counting endpoint, `messages/count_tokens`.